**I assumed context size only matters once you hit the hard limit. Why manage it at all in a Claude agent?**

There are two reasons, and the hard limit is only one of them. The Claude Cookbook's recipe on automatic context compaction (November 24, 2025) points out that tool-heavy workflows and long conversations use up the token context window quickly, so long-running agentic tasks often do exceed context limits. The second reason is quality: managing context helps avoid performance degradation and context rot. The recipe's answer in the Anthropic Python SDK is compaction, which replaces the accumulated conversation history with a summary once token usage passes a threshold that you configure, so the agent keeps working from a much smaller context.